**Is there anything on the Claude API that runs outside a workspace, or is every call pinned to one?**

Nearly every call is pinned to one. A workspace is a subdivision of your Claude organization, identified by a `wrkspc_` ID. An ordinary Claude API request, such as a Messages API call, runs in exactly one workspace and can access only the resources inside it.

Organization-level requests are the exception. Admin API calls, like creating a workspace or changing its members, don't run in a single workspace. Response headers show the difference: a Claude API response carries `anthropic-workspace-id` with the workspace your credential resolved to, and that header is absent on Admin API requests. It's also missing when a request fails before authentication completes, as with a 401 error.